**Q: I'd rather click than script. Where in the Claude Console do I connect our storage bucket for Enterprise Frontier Safeguards, and can I do it all from there?**

Open the Data retention page at platform.claude.com/data-controls/retention and select **Organization** at the top. Under **Storage destinations**, follow **Connect storage**. The Console doesn't cover everything, because part of setting up customer-owned storage for Enterprise Frontier Safeguards (EFS) takes place in your cloud account, so work through it together with your cloud team. If you use a customer-managed key, which is optional, create and register it as part of this step too.